# One run of the journal-entry skill, stage by stage

The journal-entry skill in Anthropic's finance plugin (GitHub repository anthropics/knowledge-work-plugins) sets out a five-step sequence for Claude to follow.

**First, gather source data.** What happens depends on the connection. If an enterprise resource planning (ERP) system or data warehouse is connected, Claude is to pull the trial balance for the period, subledger detail for the relevant accounts and earlier entries of the same type, and to identify the affected accounts' current general ledger (GL) balances. If nothing is connected, Claude is to suggest making a connection, pasting trial balance data or uploading a spreadsheet, and to ask for balances, supporting schedules and, optionally, prior period entries.

**Second, calculate the entry.** The method follows the entry type that was requested.

**Third, generate the journal entry.** A header names the type, period, preparer and period end date. A table follows with columns for line, account code, account name, debit, credit, department and memo, and it ends in a total row. Beneath it appear the supporting detail (calculation basis, assumptions and a reference to the supporting schedule or documentation) and a yes/no reversal line, which gives the reversal date when the answer is yes.

**Fourth, run the review checklist.** Among its checks before finalizing are that debits equal credits, the period is right, account codes are valid and map to the right GL accounts, amounts are calculated correctly with supporting detail, department or cost center coding is correct, and the memo is clear and specific enough for audit.

**Fifth, provide the output.** The skill says qualified financial professionals should review all entries before posting.